`stream.get_final_message()` supplies the finished message after a fine-grained tool streaming loop in the Claude API Python SDK. The tool sets `eager_input_streaming` so its input arrives unbuffered and unvalidated, the loop prints fragments, and the complete input is `block.input` on every `tool_use` block.

```python
client = anthropic.Anthropic()

with client.messages.stream(
    max_tokens=65536,
    model="claude-opus-5-6",
    tools=[
        {
            "name": "make_file",
            "description": "Write text to a file",
            "eager_input_streaming": True,
            "input_schema": {
                "type": "object",
                "properties": {
                    "filename": {"type": "string"},
                    "lines_of_text": {"type": "array"},
                },
                "required": ["filename", "lines_of_text"],
            },
        }
    ],
    messages=[
        {"role": "user", "content": "Write a long poem to poem.txt."}
    ],
) as stream:
    for event in stream:
        if event.type == "input_json":
            print(event.partial_json, end="", flush=True)
    final_message = stream.get_final_message()

for block in final_message.content:
    if block.type == "tool_use":
        print(block.input)
```